**Redirecting a Managed Agents agent while refusing its tool call**

A reviewer watching a Claude Managed Agents session sees the agent ask to overwrite a configuration file and would prefer a copy in another location. The refusal can carry that guidance. When the client answers the paused call with a `user.tool_confirmation` event set to `"result": "deny"`, any explanation it includes reaches the agent in the form of the rejected tool result, so the agent can try something different. The optional field for this explanation is `deny_message`.

```json
{ "type": "user.tool_confirmation", "tool_use_id": "sevt_cfg777", "result": "deny", "deny_message": "Write to config.new.json instead" }
```